A security review backlog of about three weeks and a high compliance bar for each new tool describe the conditions in regulated healthcare that kept AI use cautious at League before it rolled Claude out company-wide. Employees did have AI assistants, which brought small efficiency gains in daily work. "But it wasn't transformational by any means," said Signy Roland, AVP of AI Transformation at League, in Anthropic's Claude Enterprise case study on the company.